A museum's systems coordinator is connecting the ticketing system's login server so that Claude can look up bookings from a Slack channel. The vendor's notes name a target API and list two permissions, each in quotation marks, and he wonders how to enter them.

An authorization server connection in Claude Tag's federated agent access has two optional fields for this:

- **Resource** takes an absolute URI with no fragment and no spaces, at most 256 characters, such as `https://api.example.com/bookings`.
- **Scope** takes scope words separated by spaces, with no quotes or backslashes, at most 256 characters in total.

Both sets of rules are current behavior and may change. He removes the quotation marks and enters the permissions as plain words, such as `bookings.read events.read`. Because neither field is required, either one can be left empty.